**I'm not much of a developer, and I heard the Celigo connector for Claude lets you just say what you want in ordinary language. Did I get that right?**

Yes, that matches Celigo's claim. In its Claude marketplace listing, Celigo says the connector lets users build and manage automations across their business applications using natural language commands. That covers both creating automations and managing them. Celigo adds that this happens "all without compromising on security or governance," which is the company's own statement about its connector. The automation platform behind it is Celigo's integrator.io, and the connector gives Claude tools such as list_flows, list_flow_runs and install_template.